**Q: One Python hook function handles several events in my Agent SDK app. How do I tell what kind of input it received?**

Read the `hook_event_name` field. In the Python Agent SDK (`claude-agent-sdk`), `HookInput` is a discriminated union: it combines per-event input types such as `PreToolUseHookInput`, `PostToolUseHookInput`, `UserPromptSubmitHookInput` and `PermissionRequestHookInput`, and `hook_event_name` determines which one you have. Branch on it before reading event-specific fields. For example, `PostToolUseHookInput` has a `tool_response` field and `PreToolUseHookInput` does not.

```python
def log_event(input: HookInput) -> None:
    if input["hook_event_name"] == "PreToolUse":
        print("about to run", input["tool_name"])
    elif input["hook_event_name"] == "PostToolUse":
        print("result", input["tool_response"])
```